Dana manages legal operations for a retail chain. The attorneys keep forgetting to request updates from the outside firms running their lawsuits, and she wants the requests prepared at the start of each week without anyone having to remember.

Anthropic's claude-for-legal repository includes the `litigation-legal` plugin, whose `/litigation-legal:oc-status` command drafts status-request emails to outside counsel (OC). When scheduled, it runs weekly on Monday morning. The schedule has to be registered first, which Dana does with this command:

```
/litigation-legal:oc-status --setup-schedule
```

One prerequisite applies: the plugin's scheduled-tasks integration requires an MCP server configured in her environment, and it is not bundled with the plugin. Once the schedule is in place, each Monday run leaves its drafts in a folder dated by day under `oc-status/` for an attorney to review.